**One output, two destinations: the audit trail and Claude**

After the application runs a command for Claude's bash tool, the printed text matters in two places. Someone may later need to review what ran, which calls for a record of each command and what it produced. The text also travels back to Claude in a `tool_result`, and credentials or other secrets should be removed from it before that happens. These practices are command logging and output redaction. A container or virtual machine still isolates the session, and both practices come in addition to it.